**Reacting to untyped prompt changes and rewriting workflow agents from a mod**

Text in Claude Code's prompt box can change when nobody types: a history entry is recalled, the box is cleared, an edit is undone, or a plugin fills it. A mod that needs to notice those cases uses the hook introduced for them in Claude Code 2.1.300 (October 14, 2026), named `prompt.change`. A mod that wants to give a workflow agent a different `prompt` or `model` uses `agent.spawn`. That hook had been limited to refusing workflow agents until the 2.1.300 release added rewriting.